**What a Claude Desktop on 3P export moves without extra steps**

An export in Claude Desktop on third-party (3P) is a zip file that the user creates on the old device and imports on the new one, with version 4.23118.0 or later on both. It moves chats and tasks, their attached files and output files, and memory, including project memory. Some app preferences move too, such as keep-awake settings and prompt suggestions. One exception applies to memory: if it was paused on the old device, it is in the file but isn't imported.